A language school's essay-feedback tool is pinned to a Claude 4.x model, and its team would rather not migrate just to get long tutoring threads summarized on command. Whether they can stay put depends on the exact model ID.

On-demand compaction, the Claude API beta in which an application requests a conversation summary with `"compaction": {"type": "summarize"}`, supports four models from the 4.x line:

- `claude-opus-4-6`
- `claude-opus-4-7`
- `claude-opus-4-8`
- `claude-sonnet-4-6`

If the tool runs on one of these, it can add the parameter and the `compact-2026-09-04` beta header without changing models. `claude-sonnet-4-6` is the only 4.x Sonnet on the list. To confirm support in code, the team can call the Models API with the beta header and read the model's `capabilities.compaction`.